# Design note: files, pull request numbers and labels in the MCP SEP process

SEP-1850, a Model Context Protocol process proposal created on 2025-11-20, moved MCP's proposals (SEPs) from GitHub Issues to pull requests. It is now Final and kept as a historical record. Four design choices shape it.

**Proposals are files.** Each SEP is a markdown file in `seps/`, an arrangement that mirrors Python Enhancement Proposals (PEPs) and other standards bodies. Git supplies version control and a clear history of every change. Ordinary code review workflows apply, several contributors can work on one document, and the proposal sits naturally in the specification repository.

**The pull request supplies the number.** A SEP takes the number of the pull request that introduces its file, never that of an issue. Manual numbering invites race conditions and conflicting numbers, and this rule removes both. It also makes the path from proposal to discussion traceable and holds review in a single thread.

**Labels complement the file.** A status stored only in markdown would have to be read file by file. PR labels work with GitHub's search and filters, make SEP states visible in lists of pull requests, and lighten the load on maintainers who manage multiple proposals.

**One process is primary.** Running issues and files as two overlapping canonical processes risked divergence and confused contributors. SEP-1850 therefore named the file-based workflow the primary method, which gives newcomers less to learn, keeps the body of SEPs consistent and simplifies maintenance for sponsors, the maintainers who champion each proposal through review.